Upskilling human support agents is where Lyft directed savings that ran to millions of dollars, according to Elyse Hovanesian, the company's Product Lead for AI in Support. "We've empowered our agents to focus on those more complex issues that really require human care," she said. Hovanesian credited the savings to Lyft's use of Claude, the model behind its AI customer support assistant.